**Does calling `client.beta.messages.create()` turn on every beta?**

*I switched my Python code over to the beta namespace to get context editing and passed nothing else. That should be enough, shouldn't it?*

One more piece is needed. In the Anthropic Python SDK, `client.beta` is how you reach most beta API features, but a specific feature is enabled by adding its beta header to the `betas` field of the message request. A beta header is the string that identifies the feature, and the one for context editing is `context-management-2025-06-27`:

```python
from anthropic import Anthropic

client = Anthropic()

response = client.beta.messages.create(
    model="claude-opus-5-6",
    max_tokens=1024,
    messages=[{"role": "user", "content": "Summarize our plan"}],
    betas=["context-management-2025-06-27"],
)
```

`betas` is passed as a list, and the string includes the date suffix. The header says "context-management" even though the feature is called context editing.